**Questions and answers: who controls a website that adapts itself with Netomi's ADX?**

Netomi's Agentic Digital Experience (ADX) changes a brand's site for each customer in real time. These answers draw on statements by Netomi's Founder and CEO, Puneet Mehta, and its President, Justin Wexler.

*Does the brand hand every decision to the AI?*
No. Mehta said brand teams cannot give frontier AI unlimited discretion over a global brand. He also said they cannot design every variation ahead of time, and Netomi built Cortex, the Claude-powered interface in its ADX Studio product, because both constraints hold.

*How can a team check behavior before customers see it?*
Wexler pointed to the Experience Simulator, where teams observe ADX responding to synthetic customers with different histories, goals and circumstances. Teams refine their objectives and policies ahead of deployment and later measure the live experience against them. Scripting each possible journey is not required.

*What information does the system use when a customer types nothing?*
Mehta listed three sources of context: events in the world, the brand's existing knowledge of the customer, and the customer's behavior during the visit. A traveler who compares the same two itineraries again and again is one such signal. Netomi combines the signals within each brand's privacy and consent policies.

*What happens when the signals are unclear?*
If something is genuinely ambiguous, the AI can ask a quick question right there in the experience.

*Was safety considered in picking the model?*
It was one of four measures, alongside reliability, accuracy and quality. Mehta said Netomi chose Claude because Cortex takes sophisticated reasoning, and that Claude Fable 5.2 came out ahead on those measures among five frontier models evaluated in Cortex.